Cache diagnostics is a beta feature, launched on May 13, 2026, that explains prompt cache misses. A Messages request opts in by passing `diagnostics.previous_message_id` and including the `cache-diagnosis-2026-04-07` beta header. The API then reports a `cache_miss_reason`, which explains where the prompt cache prefix diverged from the previous turn.